**Case study: incident triage at Cognition, from ignored answers to proactive agents**

Cognition, maker of the autonomous AI software engineer Devin, found incident triage to be a weak spot for models before Claude Fable 5. This account follows a claude.com article dated July 10, 2026, based on Silas Alberti, Cognition's SVP of Research.

**The problem.** Earlier models tended to skim the surface of the logs without digging for the line that mattered. They were trained to give an answer no matter what, so, in Alberti's words, they would "confidently claim the first plausible thing they discover and then stop." Engineers learned to tune them out.

**The change.** No model before Claude Fable 5 had made proper use of Cognition's internal debugging tools. Claude Fable 5 paged through logs in the browser and drew conclusions in spite of the noise. The article tied its long working horizon to this clear-headedness in messy context. In triage it identified the root cause and also stated what it did not know, and Alberti said that this is what rebuilds trust.

**The product.** Devin can monitor production and triage a spike by itself, or watch a Slack channel and join an issue untagged. A correct call of this kind, Alberti said, feels "like a real engineer on the team."

**The outlook.** Alberti expected this mode to become the default for engineering teams. His prediction was that in a year or two, 90% of agent sessions will be proactive ones that find a problem, scan the codebase and send the engineer a message with the fix.